**Q: I stopped using `/code-review` in Claude Code because all the review work piled up in my chat. Has that been fixed?**

Yes, in Claude Code 2.1.218, released July 22, 2026. That version changed `/code-review` to run as a background subagent, a separate agent that does its work in the background. As a result, the review work no longer filled your conversation. The release also had `/code-review` keep stacked slash commands as its review target. You still start it yourself: an earlier release, 2.1.215 (July 19, 2026), stopped Claude from running the `/code-review` skill on its own.